### Which jobs belong in my service and which in the CLI?

*Sketching an architecture for a Go backend on Claude Managed Agents. I need a rule for what the service itself calls versus what gets done outside it.*

Split the work into a control plane and a data plane.

The control plane covers creating and updating agents and environments. The Anthropic CLI owns it: you define those resources as version-controlled files and sync them with `ant apply`.

The data plane covers starting sessions. Your application code owns it: the Go service holds the stored agent ID and passes it to `client.Beta.Sessions.New` whenever it needs a session.

Under this division, your backend doesn't call `client.Beta.Agents.New` while handling requests. If you must provision programmatically, that call can live in Go, but in production it runs as part of setup.